Someone who has only the git address of a plugin can install it from a Claude Code terminal session and start using it immediately. The address may begin with `git@` or `https://`, or it may use the short `owner/repo` form, and it can be pasted as well as typed. Version 2.1.337 of Claude Code introduced this as a form of the `/plugin install` command that accepts a git address:

```
/plugin install owner/repo
```